A link that a user typed can be retrieved by Claude, and so can one that came back from a client-side tool, a previous web search or a previous fetch. A link that exists nowhere except in text Claude generated is off limits. Claude Platform enforces this in the web fetch tool as a way to lower the chance of data exfiltration. It lowers that chance without removing it.